**`--capacity` and session metrics on a self-hosted runner**

The `--capacity` flag of the Claude Code self-hosted runner affects how session metrics are exposed. The runner executes cloud sessions on your hosts, and each session runs in its own child process with its own OpenTelemetry metrics. At `--capacity` above one, the runner rewrites how those child metrics are exposed. At the default `--capacity 1`, no rewrite happens, and the session's child binds its own Prometheus endpoint on port 9464 as usual. Self-hosted environments are in public beta on Team and Enterprise plans.